**Q: Claude Code shows "Can't save conversation to" followed by a folder path. Can I just quit and restart to clear it?**

Don't exit yet. When Claude Code shows `Can't save this conversation` or `Can't save conversation to <folder>`, first keep a copy of the conversation by running this before you leave the session:

```
/export
```

Then look at the folder path printed in the message, because something may be blocking it. If a file is in the way of that path, move the file. If the obstacle is a broken symlink (a link whose target no longer resolves), repair the symlink.